**Decision guide: which workspaces should a telemetry destination cover?**

Every OpenTelemetry destination registered through the Claude API beta endpoint `POST /v1/organizations/telemetry_destinations` has a `workspaces` object. Its `type` decides which of the organization's workspaces send spans to the destination. There are three values.

| `workspaces.type` | Coverage | Has a list | A workspace created later |
|---|---|---|---|
| `"all"` | Every workspace of the organization | No | Covered |
| `"include"` | The workspaces on the list, and no others | Yes | Covered only if it is on the list |
| `"exclude"` | Every workspace except those on the list | Yes | Covered until it is added to the list |

**Choose `"all"` when one collector should see the whole organization.** The coverage takes in the default workspace, archived workspaces and any workspace that someone creates afterward. There is no workspace list to maintain.

**Choose `"include"` when a collector serves a known set of workspaces.** A team that runs its own collector for two workspaces lists those two, and nothing else reaches the destination.

**Choose `"exclude"` when nearly everything should be exported.** The list names the exceptions. Keep in mind that a new workspace starts out covered, and stays covered until someone puts it on the list.

The two list-based types come with one detail about change tracking. Adding or removing a single workspace on the destination's list leaves the destination's `updated_at` timestamp as it was. An update to the destination that changes the list does move `updated_at`. A script that watches only that timestamp therefore misses single-workspace edits to an `"include"` or `"exclude"` list.